The `async_tools` field can be absent or explicitly disabled when a Claude Managed Agents (beta) session should have no async tools. The explicit form is:

```json
"async_tools": {"type": "disabled"}
```

Whichever of the two options the create request uses, the response then has `{"type": "disabled"}`. A third option that might look equivalent, `"async_tools": null`, isn't accepted by the API and returns status 400.